The bucket is activated, its ID is correct and the request body matches what worked at a previous job, yet an engineer on an HVAC troubleshooting assistant still can't link a Claude workspace to Google Cloud Storage. Some refusals come from the organization's own arrangements, so editing the script won't help. Under Enterprise Frontier Safeguards (EFS, in beta), the Admin API reports two of them in `error.details.error_code`.

`baa_confirmation_required` means that the organization has a Business Associate Agreement (BAA). In that case, turn on EFS in the Claude Console and select the checkbox about protected health information.

`workspace_policy_violation` means that the organization's policy refuses the request, for instance because it requires Anthropic Human Review, which is always off with EFS. The policy has to be changed first. Either failure changes nothing unless the `message` lists saved changes.